A test written for a subtitle-localization pipeline expects a rejection. The organization has legacy zero data retention (Legacy ZDR), so the developer uploads a file to Anthropic and asserts that the call fails. It succeeds, and she files a bug.

The behavior is expected. Under Legacy ZDR, nothing blocks a request to a Claude API feature marked "No" unless the feature eligibility table says otherwise. These features are stateful: the Files API (`/v1/files`) stores files, the Batch API (`/v1/messages/batches`) stores jobs, and code execution runs in persistent containers.

Using one of them takes that specific data outside Legacy ZDR and puts it under the feature's documented policy. Files stay until deleted or until their configured expiration, batches have 29-day retention, and container data is kept up to 30 days. If the team wants such calls stopped, its own code has to enforce that.